**Nothing got deleted, but a bug in our storage layer swapped the order of two thinking blocks in a Claude Mythos 5.2 transcript. Every block is still there, so shouldn't the Claude API accept it?**

No, having all the blocks present isn't enough. Claude Mythos 5.2 has preserved thinking, meaning that the API checks each returned `thinking` block against a record of the conversation that produced it, and order is part of what must hold. A reorder is rejected just like a block removed from the middle: the first block after the gap fails, and every later block fails with it. Depending on your setting, you lose that reasoning (`drop_block`) or the request fails (`error`). Fix the storage layer so that blocks go back in their original sequence with no interior holes.